Direct access to data held in an enterprise resource planning (ERP) system, a data warehouse or spreadsheet tools is available by connecting those tools through the Model Context Protocol (MCP). Users who do not set up such a connection can paste data and upload files instead. These are the two options offered for getting data into the Finance plugin for Claude, which handles accounting workflows such as reconciliation and month-end close.